**Q: How do language models and protein structure tools fit together in drug design, according to the Garvan Institute?**

Professor Sarah Kummerfeld, Chief Scientific Officer of the Garvan Institute of Medical Research, described them to Anthropic as two steps in sequence. Large language models can help identify a target. Protein structure prediction tools then allow researchers to design new antibodies.

Kummerfeld said this means the concept of rational drug design "is actually becoming a reality." She explained the practical difference in terms of lab work: where researchers had to do a lot of trial and error, they can now come in with a very specific hypothesis.